`BetaMcpToolset` and `BetaRequestMcpServerUrlDefinition` are the MCP classes of the Claude API Java SDK, and `BetaContextManagementConfig` is its configuration class for context editing. All three are beta-endpoint types. They are imported from `com.anthropic.models.beta.messages`, the package that pairs with `client.beta().messages()` rather than with the non-beta `client.messages()` path.

```java
import com.anthropic.models.beta.messages.BetaContextManagementConfig;
import com.anthropic.models.beta.messages.BetaMcpToolset;
import com.anthropic.models.beta.messages.BetaRequestMcpServerUrlDefinition;
```